Should-have criteria are the middle tier of the rubric in the hiring-screener skill, part of Anthropic's Small Business plugin. They are weighted and scored, and they produce the candidate ranking. The skill's reference offers four examples: years doing comparable work, specific systems or equipment, scale handled, and supervisory experience where the role includes it.